The safety analyses in Anthropic's clinical-trial-protocol skill (anthropics/healthcare) extend to vital signs, cardiac measures and devices. Vital-sign outliers are counted, with examples such as systolic blood pressure >180 mmHg or heart rate >120 bpm. Where ECG or cardiac assessments apply, the protocol reports the frequency of QTc (corrected QT interval) >480 ms or an increase >60 ms, and of LVEF (left ventricular ejection fraction) decline >10% or LVEF <50%. Device trials add malfunctions, device-related infections, need for removal or revision, and comparison to predicate device rates if available.